**An old `tunnel-setup` Secret is still in our cluster from the wrong MCP tunnel (Claude Enterprise, Helm). How do I swap in the new setup token?**

Delete the old Secret and create it again under the same name. This step applies when setup created your certificate authority (CA) and an Owner has given you a setup token for the correct tunnel. Paste the token at the prompt:

```bash
kubectl -n mcp-tunnel delete secret tunnel-setup --ignore-not-found
(
  printf 'Setup token: '; read -rs TOKEN; echo
  [ -n "$TOKEN" ] && printf %s "$TOKEN" |
    kubectl -n mcp-tunnel create secret generic tunnel-setup \
      --from-file=setup-token=/dev/stdin
)
```

Success looks like `secret/tunnel-setup created` in the `kubectl` output. The token is stored under the key `setup-token`. If your install has another name, use it in place of `mcp-tunnel` in both commands.